Halfway through a client project, a freelance developer named Tomás clicks three documentation links he found for Zoom's customer-and-agent sharing toolkit. One is out of date and two return 404. He still needs accurate reference material and some code that runs.

For stale or broken official Zoom CoBrowse SDK links, the cobrowse-sdk troubleshooting guide in the Zoom plugin for Claude advises preferring the curated references under `references/`. The reason it gives is that these are meant to stay stable even if external URLs drift.

Working code has a separate recommendation. The guide says to start from the official sample repos that the cobrowse-sdk skill references and then adapt them to one's own stack. Tomás therefore reads from `references/`, takes a referenced sample repo as his base, and changes it to fit his client's setup.